An attestation comment, in Security posture on claude.ai, begins with a question. The Security posture page can ask one while a person attests to how the organization stands on a security control, and the written answer saved with the attestation is the comment. Not every organization can save comments. Where saving them is not possible, the page displays no comment box and requests no answer.